Applications that call the Claude API over HTTP without the Anthropic SDK put the current span's trace context into the request headers themselves, so that API spans nest under their OpenTelemetry spans. This applies, for instance, when creating a Managed Agents session or sending it a user message with the `managed-agents-2026-04-01` beta header. In Python, fill the headers before the POST:

```python
import os
import httpx2
from opentelemetry.trace.propagation.tracecontext import TraceContextTextMapPropagator

request_headers = {
    "x-api-key": os.environ["ANTHROPIC_API_KEY"],
    "anthropic-version": "2026-10-21",
    "anthropic-beta": "managed-agents-2026-04-01",
    "content-type": "application/json",
}
TraceContextTextMapPropagator().inject(request_headers)

httpx2.post(
    f"https://api.anthropic.com/v1/sessions/{os.environ['SESSION_ID']}/events",
    headers=request_headers,
    json={"events": [{
        "type": "user.message",
        "content": [{"type": "text", "text": "Summarize the open issues"}],
    }]},
)
```

The copying is done by the `inject` method of `TraceContextTextMapPropagator`.